A team on Claude Sonnet 4.6 can lower its price per million tokens from $3 input and $15 output to $2 and $10 while keeping the 1M-token context window and the 128K synchronous output limit. The move also shifts the reliable knowledge cutoff from August 2025 to October 2026 and brings always-on adaptive thinking, in which the model chooses how much to think. The model that offers this is Claude Sonnet 5.6.